**Q: What does the response look like when I list a plugin's versions in the Claude Plugins API? I need to map it to a table.**

List Plugin Versions (`GET /v1/organizations/plugins/{plugin_id}/versions`, Claude Enterprise only) returns two top-level fields: `data`, an array of PluginVersion objects, and `next_page`, a paging token or null. In an example response, a version has `type: "plugin_version"` and an `id` prefixed `pluginver_`, such as `pluginver_01KaZmQpRsTuVwXyZ2b4c6d8`. Its other fields are `plugin_id`, `display_name` ("Code Review Helper"), `description`, `manifest_version` ("1.2.0"), `release_notes`, `reach` ("contained"), `created_at`, `created_by`, `components` and `content_scan`. The last three are nested in that example: `created_by` and `content_scan` are objects, and `components` is an array.